Browsing conference listings for his team's reading group, a developer-education lead wants a talk from a company that changed where people sit in an AI-assisted development process. He needs a title, a speaker and the names of what was built.

The Code w/ Claude 2026 session "Toward human-on-the-loop: How Mercari is transforming our software development into AI-native" fits. Its speaker is Yu Nakai, who, according to the session description, shares how Mercari built two things: Agent-Spec Driven Development, abbreviated ASDD, and an Agent Harness. Mercari built them to shift from Human-in-the-Loop to Human-on-the-Loop, the change named in the title. The description gives the background as well: 100% of Mercari employees use AI and 70% of production code is AI-involved, but expertise had become trapped in individual chat logs.